A photo-library app tags thousands of old captions in the background through the Claude API, and those records bury the handful of interactive searches that the C# team actually studies in its trace viewer. Someone has suggested writing a filter to drop them after export.

No filter is needed. The Anthropic C# SDK can switch OpenTelemetry spans off for a single client by creating that client with `OpenTelemetry = false`:

```csharp
// Interactive search: traced.
AnthropicClient client = new();

// Background tagging: no spans.
AnthropicClient quietClient = new() { OpenTelemetry = false };
```

The background tagger makes its calls through `quietClient`, and the search feature keeps using `client`. Because the switch applies to one client only, the tracer provider that adds `com.anthropic.sdk.csharp*` stays as it is and continues to receive spans from the search client.